**Q: Before rollout I want to load test our Claude apps gateway, but I figured that means sending a flood of real requests to Bedrock. Any way around that?**

You don't need real model traffic. Claude apps gateway, the private HTTPS endpoint that developers sign in to through your IdP and that forwards their Claude Code requests to an upstream such as Amazon Bedrock, has a load-test mode. Load-test mode exists for load testing a gateway without calling a model provider, so you can put load on your deployment, for example one on ECS Fargate or EKS, without those requests going to Bedrock.